**Q: Which SEPs cover statelessness, sessions and how requests flow in MCP? I need a reading list.**

Five Specification Enhancement Proposals (SEPs) for the Model Context Protocol (MCP) fit that list. All are Standards Track with status Final:

- SEP-2575, "Make MCP Stateless", created 2025-06-18
- SEP-2567, "Sessionless MCP via Explicit State Handles", created 2026-03-11
- SEP-2322, "Multi Round-Trip Requests", created 2026-02-03
- SEP-2260, "Require Server requests to be associated with a Client request", created 2026-02-16
- SEP-2549, "TTL for List Results", created 2026-04-09

Note that number order and date order disagree here: SEP-2575 has the highest number of the five but the earliest creation date. Each opens at `/seps/<number>` on the MCP docs site, such as `/seps/2575`.